Five minutes is the listed time for the seventh of the 13 lessons in "AI Capabilities and Limitations", a course on Claude Academy. A learner arrives at it from the lesson "Knowledge" and moves on afterward to "Working Memory". This seventh lesson is titled "Try It Out: Knowledge".